Kwame leads a research group inside a larger organization and wants spend figures only for the people in his group. Rows for the rest of the company are noise to him.

In the Anthropic Terraform provider (public beta), the `anthropic_effective_spend_limits` data source has an optional `user_ids` argument. It restricts the report to the members listed, each identified by a tagged user ID, the kind that starts with `user_`.

```hcl
data "anthropic_effective_spend_limits" "research" {
  user_ids = ["user_...", "user_..."]
}
```

Kwame replaces each placeholder with a real tagged ID. Two limits apply. The list accepts at most 100 entries. An empty list matches nothing, so if a variable feeding `user_ids` ends up empty, the report comes back with no rows rather than with every member.